# How to get from `claude-science serve` to a signed-in session on Linux

These steps apply to a Linux machine where the Claude Science desktop app is already installed. The app has closed and Claude Science is now in Claude; access ended on December 16, 2026 (January 8, 2027 for Enterprise).

1. **Check bubblewrap**, the sandbox dependency that must be version 0.8.0 or later.

   ```bash
   /usr/bin/bwrap --version
   ```

   An older copy makes the app stop with a `Sandbox unavailable:` message such as `/usr/bin/bwrap is too old`. Upgrade it, or approve a newer copy of your own if upgrading isn't possible. The repositories of Ubuntu 22.04 don't carry a new enough version, while those of Ubuntu 24.04 do.

2. **Start the app** with `claude-science serve`. It prints a local URL.

3. **Open the page.** If no browser tab appears, paste the printed URL into a browser on the same machine. To print a fresh one, run `claude-science url`. (When nothing opens on macOS, the equivalent is clicking **Claude Science** in the Dock or opening it from **Applications**.)

4. **Sign in with your Claude account.** If the process halts at claude.ai because the redirect couldn't return, select **Paste code instead**, then **Open on web**. Approve access, copy the whole code and paste it into Claude Science. This option exists in a browser tab and in the Windows app.

5. **Read any code error carefully.** For a code that wasn't recognized, or one issued for an earlier attempt, select **Open on web** again, approve access and paste the new code in full. For `PKCE state missing or expired`, select **Back** and repeat the sign-in steps.

Sign-in can also stop at claude.ai for other reasons: app access has ended for your plan, your account can't use the desktop app, or your Team or Enterprise organization hasn't enabled Claude Science yet.